**Q: My Claude Code sessions fill up faster than I expect. Is there something that tells me what to trim, and not only how full things are?**

Run the `/context` command in your session:

```
/context
```

Claude Code 2.1.74, released March 12, 2026, added actionable suggestions to this command. The suggestions covered three kinds of problems: context-heavy tools, memory bloat, and capacity warnings. Along with identifying them, `/context` began giving specific optimization tips, which is the "what to trim" part you're after.

If your `/context` output doesn't include suggestions of this kind, run `claude --version` and confirm that you're on 2.1.74 or a later version.